**Q: So here's a strange one. We added an open MCP server, no login needed, through the Enterprise Admin Console, and people using Claude in Word get asked to "Connect". Is switching OAuth off enough?**

You need a header as well. The Claude for M365 add-in, deployed through a third-party platform such as Vertex AI or an LLM gateway, is offering a sign-in that the server can't complete. In the Enterprise Admin Console, make both changes:

1. Add at least one entry under "Headers", such as `X-Tenant-ID`.
2. Set "OAuth" to "None".

The server must allow the header you add, as the add-in's CORS (browser cross-origin) requirements for connectors describe. After the change, an add-in that is already running can keep showing "Connect" until it reloads.